Inside a wedding seating planner written in PHP sits a home-made helper that opens a text file, trims a secret out of it and hands that string to whatever talks to Claude. The helper breaks whenever the app moves to another folder.

The helper can go. `Anthropic\Client`, the main client of Anthropic's PHP SDK, finds its own credential when it is constructed with no arguments:

```php
use Anthropic\Client;

$client = new Client();
```

It reads `ANTHROPIC_API_KEY` from the environment, or uses another configured credential, such as a profile created with `ant auth login`. The planner's server can therefore set the environment variable, and the developer's laptop can rely on a login profile, while both run the same two lines. This lookup describes `Anthropic\Client`; the SDK's Microsoft Foundry client reads `ANTHROPIC_FOUNDRY_API_KEY`, and its Bedrock client reads AWS credentials.